idealista's listing in the Claude marketplace suggests three requests to try, by voice or text, once the property service is connected to Claude. The first is "show me flats with a lift in the Malasaña area of Madrid for under €1,000 a month." The second is "find a motorcycle garage in Lisbon," and the third is "any rooms with a private bathroom and terrace in Florence?"